The dependency bumps look right, the files are changed, and still no review request shows up on GitHub. A developer at a bus-ticketing app attached the repository to a hosted agent and assumed that would be enough to propose changes.

In Claude Managed Agents, a `github_repository` mount is filesystem-only. It puts the repo's files on disk in the sandbox and offers no way to open a pull request. That step needs the GitHub MCP server declared on the agent too. The full sequence is:

1. Edit the files inside the mount.
2. Push the branch using the `bash` tool.
3. Open the PR with the GitHub MCP server's `create_pull_request` tool.

Two credentials are involved: an `authorization_token` for the repo mount, and a vault credential from `vaults.credentials.create()` for the MCP server.